Suppose that you once suspected a leak of the encryption key for your self-hosted Claude Managed Agents deployment and rotated that key in response. That history adds one task to your upgrade, however long ago the rotation happened. After you finish backing up the database, and while the new release has not yet been started, you also replace the signing key. Then continue to starting the new release, which migrates the database and brings up the server.